**Worked example: a financial year end from Zoho Books**

Suppose an owner is being set up by the smb-onboard skill in Anthropic's Small Business plugin, and the first accounting ledger that goes live is Zoho Books. The skill's checklist tells Claude to read the organisation record at that point, before the recipe (the demonstration run of a skill) begins. The aim is to fill the profile's three locale fields, which are country, currency and financial year end, without putting a question to the owner. Claude takes what the connector exposes.

For Zoho Books the tool is `get_organization`. According to the checklist, it returns `country_code`, `currency_code` and `fiscal_year_start_month`. The third value needs two steps of interpretation: it is a zero-based month index, and the year end is the last day of the month before the month it points to.

Assume the record shows a UK business that invoices in pounds, with a `fiscal_year_start_month` of 3.

1. In a zero-based index January is 0, so 3 is April.
2. The month before April is March.
3. The last day of March gives a financial year end of 31 March.

Treating 3 as March would put the year end a month too early. By the same method, an index of 6 means a July start and a 30 June year end, and an index of 0 means a January start and a 31 December year end.

The results go into the `## Business context` owner profile in its required formats. Country is an ISO 3166 two-letter code, Currency is the ISO 4217 code the business invoices in, and Financial year end is a day and month. Connected tools are recorded by product name, so Trello would be written "Trello" and never "small-business:trello".

```markdown
- **Connected tools:** Zoho Books
- **Country:** GB
- **Currency:** GBP
- **Financial year end:** 31 March
```